**I want an alert for Claude Enterprise sign-outs that started but never finished. I figured I'd parse the audit log export. Sound plan?**

The audit log won't show them. When an Admin API request to sign a member out everywhere (a beta endpoint) stops partway, nothing is written to the audit log, which records only sign-outs that complete.

Watch the Activity Feed instead, which is available if your organization has the Compliance API. An interrupted request appears there with `completed` set to `false`, so that field is the condition to alert on. If your own code made the call, a 503 response is another signal: whatever the request already ended stays ended, and sending it again ends the rest.